**What do I add to the message history after running Claude's tools in my TypeScript MCP client?**

Two messages, in a fixed order. In the TypeScript version of the "Build an MCP client" tutorial (Model Context Protocol docs, 2026-07-28), the `processQuery` method sends the conversation to Claude through the Messages API and keeps looping as long as Claude asks for tools. Once a round of tool calls has run, it appends Claude's own assistant message first, then a single user message that carries the tool results:

```typescript
this.messages.push({ role: "assistant", content: response.content });
this.messages.push({ role: "user", content: toolResults });
```

Here `response` is what `this.anthropic.messages.create` returned, and `toolResults` is the array of `tool_result` blocks gathered during that round. The next pass of the loop sends the extended `this.messages` back to Claude.